**The Claude Tag setup page**

The page at Organization settings › Products › Claude Tag on claude.ai (claude.ai/admin-settings) is where the setup of Claude Tag, Claude working in your Slack channels, takes place. Every step runs there except for two moments in Slack (installing the app and sending the connect message) and, if you connect GitHub, installing the Claude GitHub App. If you leave the page, your pairing is saved, but your choices on the Launch step aren't.